### `gitDiff` in the `Write` tool output (Python Agent SDK)

`gitDiff` is an optional git diff summary for the file that the Python Agent SDK's `Write` tool wrote. It has the strings `filename` and `patch`, the integers `additions`, `deletions` and `changes`, and a `status` of either `"modified"` or `"added"`. Its `repository` key gives the GitHub owner/repo when that is available and is `None` otherwise. The summary as a whole can also be `None`.

```python
# Excerpt of the Write output
{
    "gitDiff": {
        "filename": str,
        "status": "modified" | "added",
        "additions": int,
        "deletions": int,
        "changes": int,
        "patch": str,
        "repository": str | None,
    } | None,
}
```